**`defer_loading` on tools in the Claude Messages API**

`defer_loading` is an optional boolean on a tool definition in the Claude Messages API `tools` array. With the value `true`, the tool is not included in the initial system prompt. It gets loaded only when tool search returns it by way of a `tool_reference`.

```json
{
  "name": "get_stock_price",
  "description": "Get the current stock price for a given ticker symbol.",
  "defer_loading": true,
  "input_schema": {
    "type": "object",
    "properties": {
      "ticker": { "type": "string" }
    },
    "required": ["ticker"]
  }
}
```